"Recording Pipeline (Webhook -> Download -> Store)" is an example in the rest-api skill of the Zoom plugin, a Claude plugin for planning, building and debugging Zoom integrations. The plugin sits under `partner-built/zoom-plugin` in Anthropic's knowledge-work-plugins repository on GitHub, and the example's file is `skills/rest-api/examples/recording-pipeline.md`. Its stated goal is to "automatically ingest cloud recordings after meetings end." The title names the order of the work: a webhook arrives, the app downloads the files, and the app stores them.